Decoding sample tokens by hand and guessing which values Anthropic needs has eaten an afternoon for the developer of a solar installer's quote writer. She wants the service to reach the Claude API without a stored key.

Workload Identity Federation does this. The workload presents a signed JWT from its own identity provider and receives a short-lived Anthropic access token. The guesswork is avoidable, because there is a provider guide for each of eight platforms: AWS, GitHub Actions, Google Cloud, Idira Secure Workload Access, Kubernetes, Microsoft Entra ID, Okta and SPIFFE. Every guide answers the same three questions: where the JWT comes from on that platform, what its claims look like, and which issuer and rule configuration to register. She opens the one for her platform, for example `https://platform.claude.com/docs/en/manage-claude/wif-providers/gcp` for Google Cloud, and registers what it describes.